CData Connect AI, a managed MCP (Model Context Protocol) platform that links Claude to enterprise data sources, addresses security in its Claude marketplace listing. The listing says that the platform ensures trusted boundaries, and it names three things that provide them: enterprise security, granular permissions, and complete audit trails. These are the listing's own statements about the product.